A site reliability engineer is happy to let Claude review pull requests, but she does not want to hand it every git command. She is looking for a way to permit only the few that a review needs.

The PR code review example in the README of the Claude Code Base Action (`anthropics/claude-code-base-action`), which runs Claude Code in GitHub Actions, narrows the tool list through `claude_args`:

```yaml
claude_args: '--allowedTools "Bash(git diff --name-only HEAD~1),Bash(git diff HEAD~1),Read,Glob,Grep,Write"'
```

Two entries name specific git commands, `git diff --name-only HEAD~1` and `git diff HEAD~1`, each written inside `Bash(...)`. The other four entries are the file tools `Read`, `Glob`, `Grep` and `Write`. Other examples in the same README use the broader pattern `Bash(git:*)`, so the review workflow shows her the tighter form to copy.